A team on the Claude API that moves from direct Messages API calls to Managed Agents can select an inference geography on exactly the same models. These are Claude Haiku 5.5; Claude Sonnet 4.6, 5, 5.5 and 5.6; Claude Opus 4.6, 4.7, 4.8, 5, 5.5 and 5.6; Claude Fable 5, 5.1 and 5.2; and Claude Mythos Preview along with Claude Mythos 5, 5.1 and 5.2. In both products, the feature is data residency and the setting is `inference_geo`.